# Self-check: reading blocks and placeholders in local session transcripts

Each question concerns the Compliance API endpoint that returns messages for sessions on users' machines. It is available only to Claude Enterprise organizations, and coverage of some products is in beta.

**1. Does an MCP tool call need its own parser branch?**
No. MCP calls and results, along with most server tool calls and results, are normalized into `tool_use` and `tool_result` blocks. With `text`, those are the three types to handle, and any other block type becomes a `[<block type> content not shown]` placeholder.

**2. Which fields does a `tool_result` have?**
It has `tool_use_id`, `name`, `is_error`, `truncated` and a `content` array of `text` entries.

**3. A filter for `tool_use` names starting with `mcp__` finds connector (MCP server) calls. For which products does it work?**
It works for Cowork and Claude Code, which call each connector tool as `mcp__<server>__<tool>`. It finds nothing for Claude Science, where connector calls sit in code run through the `repl` tool. There you parse the `input` string and match code such as `host.mcp("<server>", "<tool>", ...)`.

**4. The first record is `content_unavailable` with reason `retention_elapsed`. Is the whole session gone?**
No. The single placeholder means the earliest calls passed the retention period, and the retained messages follow it.

**5. A user saw half an answer stream in, then canceled. Is that half in the transcript?**
No. The assistant turn is `content_unavailable` with reason `client_aborted`, which appears only on assistant turns, and the partial output is left out.

**6. Is an `oversize` message dropped from the list?**
No. A message that exceeds the per-message size bound is still returned, with an empty `content` array.